**Smaller scan limits with model discovery or a gateway**

*Q: I want the 100 KB and 400 KB skill scanning limits in Claude Desktop on third-party (3P), and I hear that means setting `supports1m` to `false` on model entries. But we use model discovery, so there are no entries to edit. Now what?*

With model discovery, begin by listing every model that you offer in `inferenceModels`. Then set `supports1m` to `false` on each Claude Opus 5.5 and Claude Sonnet 5.5 entry, and on each Claude Opus 5.6 and Claude Sonnet 5.6 entry before computers update to Claude Desktop 19.56994.0 or later.

A gateway gives you another route. Have it return `supports_1m: false` in its model list for Claude Opus 5.5, Claude Sonnet 5.5, Claude Opus 5.6, and Claude Sonnet 5.6. The gateway field has an underscore, unlike `supports1m`.